**Accepted values of the `openTelemetry` argument**

The named argument `openTelemetry` on the Anthropic PHP SDK's `Anthropic\Client` constructor takes one of two kinds of value. An options array, with keys such as `tracerProvider` and `traces`, configures OpenTelemetry tracing for the client. The boolean `false` turns spans off for that one client. Both forms appear below, where `$tracerProvider` is an OpenTelemetry `TracerProvider` built earlier.

```php
use Anthropic\Client;

$client = new Client(
    openTelemetry: ['tracerProvider' => $tracerProvider, 'traces' => ['contentMode' => 'content']],
);

$quietClient = new Client(openTelemetry: false);
```